# Code review: a staff name passed as a tool input

**Context.** A company on a Team plan built an MCP server that lets staff book meeting rooms by asking Claude. The server is protected with an API key, a long password that Claude sends with each request. To record who made a booking, the author added a name input to the Python tool function:

```python
def book_room(room, start_time, staff_name):
    ...
```

**Finding 1: the name input can't be trusted.** Claude fills in `staff_name` as a tool input. Any staff member could ask Claude to book a room in a coworker's name, and the server would record the wrong person.

**Finding 2: the API key can't settle the question either.** On Team and Enterprise plans, an Owner enters one API key in the Claude app for all members to share. The key blocks outsiders, but it is the same for every employee, so the server must not use it to identify anyone.

**Finding 3: this tool meets the criteria for OAuth.** OAuth lets each person sign in with their own account. It is the right choice when any tool records who did something, shows a person's own data, or is limited to some members of an organization. Room booking records who booked. A server that only searched the staff handbook could have kept the API key.

**Requested change.** Switch to OAuth. After a staff member signs in through the identity provider, the service that manages user accounts, Claude receives an access token. This temporary secret identifies that one person and arrives with every request. Take the booker's identity from the token instead of from `staff_name`.